**Q: On call tonight. Containers launch, no tool call ever executes, and the exit error mentions the environment key. What do I check?**

For a per-session sandbox in self-hosted Claude Managed Agents (beta), that symptom has two possible causes.

First, the worker may have neither a usable work item secret (the per-session credential) nor a key. Confirm that your launcher gets the secret into the sandbox, typically as `ANTHROPIC_WORK_SECRET`, without logging its value.

Second, the worker may be too old to run on the secret alone. The minimums are `ant` CLI 1.32.0 (1.33.0 for memory stores), Python SDK 1.5.0, TypeScript SDK 0.125.0, and Go SDK 1.72.0.

Don't add the environment key to clear the error, since it gives access to every session in the environment.